**No error, yet no cache entry**

A request to the Claude API can ask for caching and complete normally without anything being cached, or with the cache boundary sitting earlier than the developer expected. Both outcomes can come from how the platform treats a final block that is not an eligible cache target. It quietly falls back to the closest eligible block before it, and if the prompt contains none, it skips caching. This fallback is part of automatic caching, the mode enabled by putting `cache_control` at the top level of the request.